The code execution tool and the Files API shared a beta launch on the Claude Platform on May 22, 2025. With the code execution tool, Claude could run Python code in a secure, sandboxed environment. With the Files API, developers could upload files and reference them in two places: the Messages API and the code execution tool.